**`excludeDynamicSections` in the Claude Agent SDK**

`excludeDynamicSections` makes the `claude_code` preset's system prompt identical across Claude Agent SDK sessions. It moves per-user context into the first user message, leaving the static preset and your `append` text, so identical configurations share a prompt cache entry across users and machines. Set it on the preset object; it is ignored with a custom prompt. TypeScript needs `@anthropic-ai/claude-agent-sdk` v0.2.98 or later. Python spells it `exclude_dynamic_sections` and needs `claude-agent-sdk` v0.1.58 or later. Claude may follow the relocated auto memory guidance less consistently.

```typescript
systemPrompt: {
  type: "preset",
  preset: "claude_code",
  excludeDynamicSections: true
}
```